**Cheat sheet: emptying a Claude Tag Bundle's repository list in each client**

A Bundle in the Claude Tag API (beta, Claude Enterprise organizations only) has two repository lists. Update Bundle Repositories handles each list separately, according to the JSON body: a list of entries overwrites it, an empty list or `null` clears it, and an omitted field leaves it alone. The recommended way to clear is the client's own empty list.

| Client | Write access list | Read-only list |
| --- | --- | --- |
| JSON field | `repositories` | `read_only_repositories` |
| Most clients | `[]` | `[]` |
| Go | `[]string{}` in `Repositories` | `[]string{}` in `ReadOnlyRepositories` |
| Java | `List.of()` | `List.of()` |
| CLI | `--repository '[]'` | `--read-only-repository '[]'` |

This body clears write access entries and keeps the read-only list as it is:

```json
{"repositories": []}
```

**Removing only some entries.** A sent list never appends. Everything that you leave out is dropped, including entries that someone added in claude.ai. Call Get Bundle Repositories, merge the entries worth keeping into your copy, and send the result. Order, letter case, and duplicates make no difference.

**What an empty list leaves behind.** Clearing doesn't end the access that a removal leaves, such as write access from another Bundle, or the access that reads never list. Two unlisted kinds can come back to life. Access to a disconnected GitHub organization can work and reappear if the connection is restored, and access to a repository that the GitHub App stopped reaching can do the same if the repository returns. Change these in claude.ai. The single exception is adding `owner/*`, which drops access to the repositories that the GitHub App stopped reaching in that organization.